**From company incorporation to payments in one marketplace listing**

Incorporating a company with Stripe Atlas, setting up hosting, domains and databases, building and debugging integrations with help from the Docs, and accepting payments while managing a business with Stripe all appear together in one plugin description on claude.com. The listing that names these four kinds of work belongs to the Stripe plugin in the Claude plugin marketplace.